Thirty days, measured from sandbox creation, is how long sandbox state lasts in Claude Managed Agents. Within that window, work can be picked up again from a checkpoint, which the launch-your-agent skill's design notes count among the reasons iteration is cheap. The limit applies to sessions, the running agent instances that keep conversation history and sandbox state: checkpoint resumption is available up to the point when the sandbox reaches 30 days of age.